**Q: `paths` vs `document_ids` in the `file_upload` browser tool (beta Messages API): what's the difference?**

They are two ways of naming the files that `file_upload` puts into a file-input element. `paths` is an array of file paths on the browser executor's filesystem, so the files have to be located there. `document_ids` is an array of references to files the harness has staged, intended for deployments where the browser executor cannot read the caller's filesystem.

Both fields hold strings, and both carry `minItems: 1`, so an array you supply needs a minimum of one item. Each field is optional or null on its own, but a `file_upload` call requires at least one of them.